**Worked example: an invoice built from scratch with pdf-lib**

pdf-lib is a JavaScript library, released under the MIT license, that creates and modifies PDF documents in any JavaScript environment. The PDF skill reference in Anthropic's anthropics/skills repository uses it to build a one-page invoice.

The program begins with an empty document from `PDFDocument.create()`. It embeds two fonts, Helvetica and Helvetica Bold, adds an A4 page of `[595, 842]`, and reads the page's dimensions with `getSize()`. These lines run inside an async function.

```javascript
import { PDFDocument, rgb, StandardFonts } from 'pdf-lib';

const pdfDoc = await PDFDocument.create();
const helveticaFont = await pdfDoc.embedFont(StandardFonts.Helvetica);
const helveticaBold = await pdfDoc.embedFont(StandardFonts.HelveticaBold);
const page = pdfDoc.addPage([595, 842]);
const { width, height } = page.getSize();
```

Next come the title and a header background. `drawText` accepts a position, size, font and color, and `drawRectangle` accepts a position, width, height and color. Both colors come from `rgb()`. The title's vertical position is calculated from the page height.

```javascript
page.drawText('Invoice #12345', {
    x: 50, y: height - 50, size: 18,
    font: helveticaBold, color: rgb(0.2, 0.2, 0.8)
});
page.drawRectangle({
    x: 40, y: height - 100, width: width - 80, height: 30,
    color: rgb(0.9, 0.9, 0.9)
});
```

The line items are an array of rows, and two nested loops draw each cell as a separate piece of text. After each cell the x position grows by 120, and after each row the y position drops by 25.

```javascript
const items = [
    ['Item', 'Qty', 'Price', 'Total'],
    ['Widget', '2', '$50', '$100'],
    ['Gadget', '1', '$75', '$75']
];
let yPos = height - 150;
items.forEach(row => {
    let xPos = 50;
    row.forEach(cell => {
        page.drawText(cell, { x: xPos, y: yPos, size: 12, font: helveticaFont });
        xPos += 120;
    });
    yPos -= 25;
});
```